**Q: Is there a Claude plugin for working with data lakes on AWS? What's it called and what does it do?**

Yes. The plugin is called AWS Data Analytics, and it appears in the Claude plugin marketplace at claude.com/marketplace/plugins/aws-data-analytics. Its listing sums it up in one line: "Data lake, analytics, and ETL workflows with S3 Tables, AWS Glue, and Athena." ETL stands for extract, transform, load, the process of pulling data out of one system, reshaping it and writing it into another. The short summary names three AWS services, namely S3 Tables, AWS Glue and Athena, although the listing's longer description of AWS Data Analytics names several more services beyond those three.